**Is there some account setting that keeps Claude Mythos 5.2 from rejecting conversations where we rewrote earlier messages?**

No. Claude Mythos 5.2 and Claude Fable 5.2 enforce the preserved-thinking prefix check, the test that the conversation before a replayed thinking block hasn't changed, for every account. Claude Fable 5.1 differs: there a 400 is possible but not certain. On the 5.2 models an edited history returns a 400 unless the request sets `prefix_mismatch_behavior` to `"drop_block"`, which drops the invalidated blocks instead. Leaving the field unset doesn't help, because the record-only mode, where a mismatch only shows up as a `thinking_mismatch_allowed` entry, isn't offered on these two models. The control you have is per request, through that field.